A food-truck festival has been cancelled for good, and its vendor-briefing bundle has eleven revisions stored on Claude Platform. The developer starts sketching a loop to clear the revisions one by one before removing the bundle.

One call is enough. Deleting a custom Agent Skill through the Claude API deletes all of its versions with it. In the Python SDK:

```python
client = anthropic.Anthropic()

client.skills.delete(skill_id="skill_01AbCdEfGhIjKlMnOpQrStUv")
```

The reach of that call deserves a check first. Versions that some application pins by a `skver_01...` ID are removed along with the newest one, so the developer confirms that nothing still lists this `skill_id` in a Messages API `container`. Custom Skills are shared across the whole workspace, and any API key with access to the workspace can read, use and delete them, including Skills that a colleague uploaded.